**If I leave out the `citations` field, what's the default?**

*I assumed optional meant "on unless disabled." Half of my `search_result` blocks set it and half skip it.*

It's the reverse. In the Claude Messages API, citations are disabled by default for `search_result` blocks, so a block without the field hasn't opted in. To turn citations on, add this to the block:

```json
"citations": { "enabled": true }
```

Your half-and-half request has a second problem. The setting is all-or-nothing per request: every search result must have citations enabled, or every one must have them disabled. A request that mixes the two results in an error. Set the field in the one function that builds your blocks so they always agree.